A fitness coaching app defined `log_workout` earlier in the chat with just a `minutes` field. Now the user pairs a heart-rate strap, and the tool needs another input. The developer considers naming it `log_workout_v2`.

A new name isn't needed. With the Messages API beta header `inline-tools-2026-09-15`, a different definition under the existing name replaces the earlier one from that position onward. This block goes in an appended `role: "system"` message:

```json
{
  "type": "tool_addition",
  "tool": {
    "type": "tool_definition",
    "definition": {
      "name": "log_workout",
      "description": "Record a finished workout.",
      "input_schema": {
        "type": "object",
        "properties": {
          "minutes": { "type": "string" },
          "heart_rate": { "type": "string" }
        },
        "required": ["minutes"]
      }
    }
  }
}
```

Moving a server tool to a newer version works the same way. If the app retries and sends this identical definition twice, the repeat changes nothing.